For a meetup talk on cutting API costs, a developer who runs a birdwatching app is preparing slides about sending thousands of sighting notes to Claude at half price and collecting the answers later. One slide lists the trade-offs, and she wants its data-handling line to be accurate.

The feature in her talk is the Message Batches API, served at `/v1/messages/batches`, which processes Messages requests asynchronously at a 50 percent discount. Anthropic states two data-handling statuses for this endpoint, and both are negative. It is not eligible for zero data retention (ZDR), and it is not eligible for HIPAA.

Her slide can therefore read: "`/v1/messages/batches`: ZDR not eligible, HIPAA not eligible." Beneath the ZDR entry she can add the stated detail, which is 29-day retention with storage required for asynchronous processing.